**Decision Guide: Which Law Student Skill Fits the Task?**

The Law Student plugin in the Claude marketplace divides study work among named skills. Four of them answer to four common situations.

**You have a case to understand.** Choose case-brief, which briefs the case in your preferred format. It is meant for use when you say "brief [case]", "what's the holding in" or "case brief", or when you paste a case. If you are in drill-me mode, expect to state the holding (what the court decided) yourself first.

**You may be questioned in class.** Choose cold-call-prep. A cold-call is a professor calling on a student to answer in class. The skill predicts the questions that the professor is likely to ask, drills them Socratically, and flags where you are shaky so that you know what to re-read before class.

**You have past exams from the same professor.** Choose exam-forecast. It analyzes those exams for subject weighting, recurring issue-spot traps, favored hypo (hypothetical) types and the policy-vs-doctrine mix, and it forecasts likely emphases.

**You are studying for the bar.** Choose bar-prep-questions. It supplies either MBE (Multistate Bar Examination) or essay questions, aimed at your weak subjects and your bar jurisdiction. It also tracks your misses and comes back to the patterns in them. Phrases such as "bar prep", "MBE questions" and "practice essay" are the intended cues.